To find out when an organization's security controls were assessed in a Compliance API Security posture response, read the timestamp in `evaluated_at`. That time is the time of the request itself, because controls are evaluated whenever the endpoint is called. The cURL call below triggers one such evaluation through `/v1/compliance/organizations/{organization_id}/security_posture`:

```bash
curl --fail-with-body -sS \
  "https://api.anthropic.com/v1/compliance/organizations/91012d09-e48b-438e-a489-1bebfd8fa6f9/security_posture" \
  -H "x-api-key: $ANTHROPIC_COMPLIANCE_ACCESS_KEY" \
  -H "anthropic-version: 2026-10-21"
```